The desktop extension allowlist on Claude Team and Enterprise plans restricts what members can install in Claude Desktop. While it is on, members can install the listed extensions from the directory, but not other directory extensions and not any extension from an `.mcpb` file. For that reason, an organization should upload the extensions it builds, and it should build the list before turning the allowlist on so that members keep the extensions they need. It is off by default, unless the organization's configuration turns it on.